The amount that a customer really pays Anthropic stays hidden from the company whose app runs Claude for that customer. What the company can monitor is how much each customer uses and what portion it paid itself, either in the Claude Console or by grouping results by `user_profile_id` in the Usage and Cost Analytics API (beta). This boundary on cost information applies to platforms that offer linked billing, which is also in beta.